**Q: Does the constructor of the Rust MCP tutorial client connect to anything, and where does the HTTP timeout get set?**

It connects to nothing. In the Model Context Protocol (MCP) client tutorial for Rust, `MCPClient::new` builds the HTTP client and leaves the rest empty:

```rust
fn new() -> Result<Self> {
    Ok(MCPClient {
        http: reqwest::Client::builder()
            .timeout(REQUEST_TIMEOUT)
            .build()
            .context("Failed to build HTTP client")?,
        session: None,
        tools: Vec::new(),
        output_schemas: HashMap::new(),
    })
}
```

The timeout is set on the `reqwest` builder. `REQUEST_TIMEOUT` is `Duration::from_secs(120)`, and it applies to each request sent to Anthropic's Messages API. A fresh client has no MCP session, no tools and no output schemas. A separate method, `connect_to_server`, fills those in after it starts the server.